Every Monday, Tomasz opens dozens of customer records by hand and copies their Claude usage into an internal dashboard for his recruiting-software startup. The customer list is growing, and he wants a scheduled job to do the copying.

His startup offers Anthropic's linked billing (beta), in which each paying customer organization has one user profile in the startup's app and Anthropic bills that customer directly. The programmatic route is the Usage and Cost Analytics API, which is in beta. Tomasz groups the results by `user_profile_id`, so that usage is broken out per customer profile. The API's usage endpoint returns tokens, which suits a dashboard of consumption. Money figures come from the separate cost endpoint. The job should allow for lag, because API data typically refreshes within four hours and can take up to 24 hours.